**Duplicate names and XML tags in plugin components**

Two commands with the same name get a plugin upload refused in a Claude Enterprise organization, and so do two same-named agents or skills. When comparing, count the subfolder: it forms part of the name for commands and agents nested under `commands/` or `agents/`, except files or subfolders named directly in the manifest. Skills face one more Plugins API requirement, whether under `skills/` or a path listed in the manifest's `skills`. Each `SKILL.md` must have valid YAML frontmatter whose `name` and `description` are free of XML tags like `<example>`.